**The Feature Factory: a self-learning development system built on Claude Code**

Twilio provides programmable tools and APIs that let developers and businesses add voice, video, text messaging, email and authentication to their own applications. Michael Carpenter, Director of Product on its Programmable Voice team, had spent 11 years at the company when Anthropic interviewed him for a customer Q&A. According to that Q&A, he built a system called the Feature Factory over 51 days, working solo with Claude Code.

Carpenter said the project did not begin by asking whether AI can help, since in his view everyone knows that AI can help write code. His question was: "how do you structure AI collaboration to produce work you'd actually ship?" He ruled out prototypes as the goal. The target was production-ready serverless functions with test coverage, error handling and documentation.

The Feature Factory is his answer to that question. It accepts a brainstormed idea and passes it through a pipeline of specialized subagents, each an agent responsible for one stage of the work:

1. Architect
2. Spec
3. Test generation
4. Development
5. Review
6. Documentation

What comes out of the pipeline is a set of specs, tests, working code and documentation. Anthropic's Q&A calls the system self-learning, and Carpenter said that this learning is where the real leverage lies.

The project's output is a Claude Code plugin. In Carpenter's words, it "packages hundreds of hours of accumulated Twilio knowledge so any developer can use Claude Code with Twilio and get the benefit of everything the system has ever learned." The Q&A lists 425 API tools packaged into that plugin.